**Q: For my MCP server I planned to stop webhook delivery after ten straight failures. Is that a reasonable rule?**

The threshold is yours to define, but the guidance points away from fixed counts. Under SEP-3415, the MCP Events Extension (created 2026-10-05, Final), a server MAY suspend delivery after repeated failures, which appears as `deliveryStatus.active: false`. The implementation guidance is to base suspension on a sustained failure rate over a meaningful sample.

The example given is a failure rate above 95% over a rolling 60-minute window, with a minimum of 100 delivery attempts. That shape avoids two mistakes. A brief endpoint blip doesn't suspend a healthy subscription, and a low-traffic subscription isn't suspended on a handful of failures. A later successful refresh by the client reactivates delivery.